Two colleagues at a university media office need different things from the same alumni interview edit. One wants to keep refining it in professional editing software, and the other wants a video file to share. The Eddie AI plugin, listed in the Claude marketplace, provides both routes out. A user can export the timeline, meaning the arranged sequence of clips, to Premiere, DaVinci Resolve or Final Cut Pro, where the cut can be finished. A user can instead render an MP4. The first colleague would export the timeline to whichever of the three editors she works in, and the second would render the MP4. Both options follow the step in which Eddie builds the edit from requests made to Claude.